The Zoom plugin's Video SDK React Native runbook, part of the partner-built Zoom plugin in anthropics/knowledge-work-plugins, carries a warning about naming: "SDK/API names can drift by version; validate current names against docs/raw-docs before release." The official docs it points to include https://developers.zoom.us/docs/video-sdk/react-native/, and its raw docs are paths listed as being in the repo, such as `raw-docs/developers.zoom.us/docs/video-sdk/react-native/`. The check is meant to happen before a release.